A platform migration led by Chen touches dozens of services in one pull request, and each service folder carries its own long list of review instructions. The check run on the pull request reports that some of those files didn't fit.

Code Review in Claude Code has a size limit for subdirectory `REVIEW.md` files, which add review checks for changes under their folder on a protected branch. For the paths a pull request changes, those files should total no more than 150,000 bytes. The root `REVIEW.md` isn't counted in that total. Because Chen's change reaches so many paths, many files add up at once. The remedy is to shorten them. He starts by cutting general project background, which belongs in `CLAUDE.md`, and keeps only lines that change review behavior.